Every outgoing call from an apartment-hunting assistant passes through a small gateway, where the developer labels each route with a short description. One label is blank: which route do the data handling terms for Claude's reading of rental listings apply to?

Listings are opened by the web fetch tool, which retrieves full content from webpages and PDFs. The endpoint named in its data handling terms is the Messages API's `/v1/messages`, when the request includes the `web_fetch` tool. The label therefore depends on the request's `tools` array containing an entry like this:

```json
{"type": "web_fetch_20250910", "name": "web_fetch", "max_uses": 5}
```

For such requests, zero data retention (ZDR) status is "Eligible", with restrictions for Covered Models, and HIPAA status is "Not eligible". Versions from `web_fetch_20260209` onward are not eligible for Legacy ZDR or EFS ZDR by default, and website publishers might retain request data under their own policies.